`stop_reason.type` decides whether a `session.status_idle` event ends the drain loop that follows a `user.interrupt` in Claude Managed Agents. Any value other than `requires_action` breaks the loop, while `requires_action` leaves it running. The loop's only other exit is a `session.status_terminated` event, which needs no further test. Both exits appear in this TypeScript loop over the session's event stream:

```ts
for await (const event of stream) {
  if (event.type === 'session.status_terminated') break
  if (
    event.type === 'session.status_idle' &&
    event.stop_reason.type !== 'requires_action'
  ) break
}
```